Config, fencing, memory, skills, grounding, presentation, the executor frame and events are needed by both roles in Claude Commerce Agents, the shopping role that serves customers and the merchant role that serves staff. The anthropics/commerce-agents repository keeps these shared pieces together in one place. That place is the pip package `commerce-common`, which Python code imports as `commerce_common`.